**Q: What's the point of `/v1/user_profiles` on the Claude API? Everything works fine for us without it.**

It matters when your code serves end customers: a platform, a gateway, or resold API access. A user profile is a record for one such customer. You register the customer once, then attach the profile's ID to that customer's requests.

The benefit shows up in safety enforcement. With attribution in place, an enforcement action can apply to the specific customer instead of to your whole organization. A request that carries no profile isn't attributed to any customer, so untagged traffic gives no way to single one out. User profiles are a separate API from the Admin API; `POST /v1/user_profiles` creates a profile and returns its `uprof_` ID.